A timing result is meant to reflect how a candidate Claude model would behave once shipped. To get that on the Claude API, a developer first makes the code changes the candidate's breaking changes call for, keeping them behind a flag or inside a test runner, and only then measures. Candidates that are passed over never need the complete process, which goes to the chosen model alone. A model switch made for speed is, in this sense, a migration.